**Q: We run RAG in production and want a bit more than embeddings give us, but finance won't accept a fee on every query. Is there a middle option?**

Hybrid search with contextual BM25 fits that. The Claude Cookbook guide "Enhancing RAG with contextual retrieval" (September 13, 2024) names it the choice for a balanced production system. It combines semantic search over contextual embeddings with BM25 keyword search using the same chunk-specific context, and it catches keyword-specific queries that embeddings miss. The guide credits it with 93% Pass@10 on its codebase dataset, meaning the correct chunk landed in the top 10 results that often, without per-query costs. The price is operational: hybrid search requires Elasticsearch infrastructure, which your team has to maintain.